**What's KC certification, and had Lotte Homeshopping automated checks for it?**

KC certification is Korea's product safety standard. At the time of Anthropic's case study on Lotte Homeshopping's use of Claude, the company was integrating automated verification systems for regulatory requirements, with KC certification given as an example. The work was described as in progress, so it should not be read as finished. It accompanied the growth of Moni, the company's Claude-powered quality assurance assistant, which had reached categories including home appliances and discretionary items as of January 2025.